**Q: Why did Claude Code catch on inside Shopify, and were the gains only in coding?**

Andrew McNamara, Vice-President & Head of Machine Learning at Shopify, credited integration. In Anthropic's Shopify case study he said, "Claude Code has transformed how we build internal tools at Shopify," and continued: "It's pretty heavily used across the company because it integrates directly with our platform for standing up tools." He added that he could build things much faster himself. The gains he reported went beyond code: "Everyone is way more efficient just from using these models—not just in terms of coding but also content creation, email writing, and countless other use cases."